Two headers and one permission stand between a client and an organization's activity history in Anthropic's Compliance API. The headers are `anthropic-version: 2026-10-21` and `x-api-key`. The value of `x-api-key` begins with `sk-ant-admin01-` when it is an Admin API key and with `sk-ant-api01-` when it is a Compliance Access Key, and both kinds can call the Activity Feed. Whichever kind is chosen, the permission it must hold is the scope named `read:compliance_activities`.